**We serve customers on the Claude API and are adding Amazon Bedrock and Microsoft Foundry. I assumed one fresh organization per platform would keep user profiles tidy. Right?**

That is the arrangement to avoid. Create every user profile in the organization that already serves your end customers on the Claude API. This applies to Amazon Bedrock, Microsoft Foundry, and Claude Models on Google Cloud (Google managed) whenever you also serve end customers on the Claude API.

Don't open a new organization for each platform. If you keep a separate organization for your company's own usage, profiles don't belong there either. With everything in the customer-serving organization, each end customer has one user profile and one ID, shared across the Claude API and these three platforms.